Every summer a physics professor loses students who understood parts of the group's simulation code, and what they knew leaves with them. He wants a form of project knowledge that stays put and that newcomers can use as well.

Anthropic's article on Skyline, the open source protein analysis software maintained at the University of Washington's MacCoss Lab, points to AI context: the recorded documentation and instructions that tell Claude about a project. According to the article, context, once built, is available to every contributor and persists across the project's lifetime in a way that human institutional knowledge never does. The lab knows this turnover well, since grad students finish degrees, postdocs move on and interns leave at summer's end. Principal developer Brendan MacLean says the context must be maintained deliberately and versioned, either in its own repository or alongside the code.